The prefix `env_` marks the identifier of an environment in Claude Managed Agents (beta). A Java setup program obtains that value once `client.beta().environments().create(...)` has returned, by reading it from the resulting object. If the result was assigned to a variable called `environment`, the Anthropic Java SDK expression to use is `environment.id()`:

```java
var environmentId = environment.id(); // env_...
```